**Q: Claude Tag keeps getting stopped on an action we're fine with. Do I need to write a permissions config file or pattern syntax to allow it?**

No file or pattern syntax is involved. Use Auto mode allow rules in the Claude Tag admin settings at `claude.ai/admin-settings/claude-tag`. They are plain sentences that pre-approve actions Claude's permission checker would otherwise flag or stop.

The rules cover the sessions of a scope, which is a channel, a workspace, or the whole organization, so you can set the approval at the level where it belongs. Most controls in these admin settings need the Owner role or, on the Enterprise plan, the Claude Tag Admin permission.